Two engineers at a car rental group compare notes and disagree. Both query the same regional Claude organization for its enforced settings. Omar sees keys from across the whole company in the reply, while Bea sees only the keys of that region.

Both results are correct. In the Compliance API's effective organization settings response (`GET /v1/compliance/organizations/{org_uuid}/settings`), the `api_keys` array lists every Compliance Access Key configured for the parent organization, the one that the regional organizations are linked under. The array is the same whichever linked organization you query. The exception is a key for one organization, which lists only that organization's keys, and Bea is calling with such a key.

For a company-wide key list, use a key that covers the parent organization and has `read:compliance_org_data`, and read `api_keys` from a single linked organization's response.